**`client.beta.sessions.events.send` and a stored session ID**

`client.beta.sessions.events.send` is the Python SDK method that delivers events to a Claude Managed Agents (beta) session, and it also brings an idle session back to work. Because sessions persist between interactions, you pass the ID that you saved earlier along with a normal `user.message` event. Here `stored_session_id` holds that saved value:

```python
client.beta.sessions.events.send(
    stored_session_id,
    events=[
        {
            "type": "user.message",
            "content": [
                {"type": "text", "text": "Add a changelog entry for the fix you wrote."},
            ],
        },
    ],
)
```